# Troubleshooting: first requests in "Claude with Google Cloud's Vertex AI"

These entries cover early problems when following the Claude Academy course "Claude with Google Cloud's Vertex AI", which calls Claude from a Jupyter notebook with the Anthropic Python SDK.

**The SDK was installed without Vertex AI support.**
Connecting to Google Cloud's Vertex AI depends on components that come with the `[vertex]` extra. Install the package the way the course does:

```bash
%pip install "anthropic[vertex]<1"
```

**The client still contains the placeholder project.**
Check the line that creates `AnthropicVertex`, the SDK's client for Vertex AI:

```python
client = AnthropicVertex(region="global", project_id="your-project-id")
```

The string `"your-project-id"` is a stand-in. The `project_id` argument has to be your real Google Cloud project ID, which the project selector in the Google Cloud Console shows.

**Temperature or a prefilled assistant message is rejected in a later lesson.**
Check whether you moved to a newer model or a newer package. The course keeps the model `claude-haiku-4-5@20251001` and an SDK version below 1 from start to finish, because newer ones reject settings that its later lessons teach, including temperature and prefilled assistant messages. Return to that model ID and to `anthropic[vertex]<1`.

**The output is full of technical details.**
Nothing has failed here. A call to `client.messages.create` hands back a complex object with lots of metadata. If you stored the result in a variable called `message`, this expression gives only the generated text:

```python
message.content[0].text
```